**After I update a Workspace through the Claude API, what comes back? Only an OK, or the whole record?**

You get the Workspace itself. A successful call to the Claude API's beta Update Workspace endpoint, POST `/v1/organizations/workspaces/{workspace_id}`, returns a `BetaWorkspace` object.

The example 200 response carries these fields:

- `id`, which starts with `wrkspc_`, as in `wrkspc_01AbCdEfGhJkLmNpQrStUvWx`
- `type`, with the value `"workspace"`
- `name`, `display_color` and `tags`
- `created_at` and `archived_at`, both timestamps
- `compartment_id`
- `data_residency` and `inference_data_privacy`, both nested objects
- `external_key_id`, the ID of the customer-managed encryption key configuration
- `user_profile_id`, the ID of the attached user profile

If you changed `name` or `tags`, look for those fields in this response body.